Running `npm install` or `pip install -r requirements.txt` is how Claude Sonnet 5.5 should unblock a test run when a project's declared dependencies are the only thing absent. The install goes through the package manager and lockfile that belong to the project. Sudo is off limits, as is the system package manager, and the model installs nothing if it has been told not to. These rules are part of the verification paragraph, the system prompt text recommended for coding agents on Claude Sonnet 5.5 that report changes as done without test or build output.